**Starting and growing a CLAUDE.md file**

CLAUDE.md is a configuration file holding project context for Claude Code, and Anthropic's guide says it turns Claude Code from a general-purpose assistant into a tool configured specifically for a codebase. The guide recommends a simple beginning: basic project structure and build documentation. From there, the file should expand based on actual friction points that appear in the workflow.